Some brand positioning decisions are still unsettled when guidelines get generated, and new content can run into them. In that case Claude is told to note the unresolved point, follow the agent's recommendation recorded with it unless the user says otherwise, and propose settling the matter when its effect on the content is significant. Tribe AI's Brand Voice plugin for Claude Cowork calls these items open questions and keeps them in the guidelines' "Open Questions" section; the handling rules are in its brand-voice-enforcement skill.